# Briefing: How design-space-explore Keeps the Engineer in Control

The `design-space-explore` skill, part of Anthropic's Claude for Manufacturing plugin, generates many variants of an existing Autodesk Fusion model. Four of its rules limit what Claude does on an engineer's behalf.

**The plan is approved first.** Parameters, ranges and the resulting variant count must be agreed before the batch runs. Counts grow quickly, and five parameters at five values already amount to 3,125 combinations. A live CAD connection makes 3,000 low-value variants as easily as 30 good ones, which is why the skill describes this gate as its one real chance to prevent a runaway job.

**The original is left alone.** Claude is told never to modify the base model in place. Each variant is a new document or a clearly named configuration of the base, which leaves nothing to approve or roll back on the original. Claude states what was created and where.

**Judgment stays elsewhere.** The skill runs no analysis and decides nothing about the trade study. It delivers a handoff package made of the variant manifest (the per-variant record) and a generation report covering what succeeded, what failed to regenerate and why, and what was skipped and why. An analysis tool or a person evaluates the package and returns results into it, and the plugin's `trade-study-report` skill then consumes them.

**Documents are shown.** Every document the skill produces is printed in full in the reply. An additional Word or Excel copy is acceptable, never `.txt`, but a file cannot replace the reply, because a document only on disk has been neither seen nor checked. Records passed to another skill are saved and summarised instead of pasted as raw YAML. The name on an approval is asked for and never taken from the account.